**Marketplace list returns entries we never created as an org. How do I trim it to our GitHub-backed ones, and what's the sort order?**

Those extra entries are likely members' personal marketplaces. `GET /v1/organizations/plugin_marketplaces` in the Claude Enterprise Plugins API returns them together with the organization's own marketplaces.

Two filters narrow the list. `owner_type` takes `organization` or `user`, so `organization` drops the personal ones. `source` filters by where the content comes from; a marketplace's source is `manual`, `github`, `gitlab`, or `public_git`, and `github` is the one you want.

Results are ordered by `created_at` descending, which puts the newest marketplace first. `limit` accepts 1 to 1,000. The call requires an Enterprise Admin API key with the `read:plugins` scope.